An HR director keeps hearing that AI at work is a matter for software engineers. She would like to see how a company uses it in departments like hers before she raises the idea with the heads of legal and marketing.

One place to look is Anthropic's Enterprise AI Transformation Guide. Besides setting out a three-step approach of laying the foundation, launching a pilot and scaling impact, the guide says it shares how teams at Anthropic deploy AI across functions. The range it names runs "from engineering and legal teams to marketing and HR."

Her own function is on that list, as are those of the two colleagues she plans to approach. These examples come from Anthropic's internal teams, so they show how Anthropic itself deploys AI in technical and nontechnical departments.